A developer who wants to switch thinking off for Claude Fable 5.2 has no setting to do it, and no second mode to pick either. The model (`claude-fable-5-2`) runs with a single thinking mode that stays enabled on every request and lets it judge how much thinking to do. That mode is called adaptive thinking. What remains adjustable is the depth of the thinking, which is set through the effort parameter of the Claude API.